**Comparing the two dev processes of the copilot-kit-ag-ui finance assistant**

Running `npm run dev` in the Claude Managed Agents × CopilotKit quickstart (`managed-agents/copilot-kit-ag-ui` in anthropics/claude-quickstarts) starts two processes: the Vite web app and the Express server that hosts the CopilotKit runtime. They behave differently when something goes wrong.

| | Web app (Vite) | Server (Express) |
| --- | --- | --- |
| Default port | :5173 | :8787 |
| Port already in use | Picks the next free port on its own, so the printed URL changes | Set `PORT` |
| Role in a chat request | Dev proxy forwards `/api/copilotkit` | Receives the forwarded request |

The proxy ties the two together. Its target is set in `web/vite.config.ts` and points at :8787, so moving the server with `PORT` in dev calls for a second change, updating that target to match.

That forwarding also determines where to look for faults. A healthy web server combined with chat errors in the browser is a reason to read the server logs on :8787, since that is where `/api/copilotkit` requests end up.

Both parts are installed from a single npm workspace root, and one dependency must exist there only once. The AG-UI client and the CopilotKit runtime exchange RxJS observables, so `package.json` pins one `rxjs` version through `overrides`. Duplicate copies of `rxjs` produce `instanceof` errors mentioning Observable. Reinstalling from the workspace root lets the pin apply.